Getting the right SQL syntax immediately is easier when the request states the dialect upfront. A request can also name the tables, though Claude will help locate them if the user does not know them. It should say whether the query is one-time or needs to be idempotent (safe to re-run), and, if it will recur, whether date ranges should be parameterized. Anthropic's Data Analyst plugin offers this advice as the user tips for its `/write-query` skill.